**MCP Tasks as an extension**

MCP Tasks is an extension to the core Model Context Protocol specification that adds asynchronous execution for long-running operations. It is specified in the modelcontextprotocol/ext-tasks repository on GitHub and uses the standard MCP extension negotiation mechanism. Host support varies by client, and task support requires explicit opt-in from both the client and the server.